**Sprint planning: one ticket or two for getting Claude keys out of our sandbox?**

*We run Claude Managed Agents with a `limited` cloud sandbox. I want zero Claude API keys reachable from it. How should I scope the work?*

Open two tickets, split by who owns the key. The first is the migration: find each key, identify its owner, move the affected Claude API calls out of the sandbox, and remove every API key that another organization owns. The second is a separate follow-up for what the migration deliberately leaves: keys of the session's organization, meaning the organization that runs the session, and keys of its trusted organizations, whose credentials an admin has allowed in your sandboxes. Closing only the first ticket leaves that second group in place. Managed Agents is in beta (header `managed-agents-2026-04-01`).